**Is there any way to run ads in ChatGPT without leaving Claude? I just started handling our paid channels and I already work in Claude most of the day.**

Yes. The Claude marketplace lists a plugin called OpenAI Ads by Markifact that does this. OpenAI Ads is the name for ads in ChatGPT, and the plugin lets you create them, manage them and report on them from within Claude. The marketplace listing sums up the scope in one line: "Create, manage and report on OpenAI Ads in Claude." It works through Markifact's OpenAI Ads MCP, and the listing page has an "Add to Claude" button for adding it.